**I've been using the Zoom plugin for Claude for a while. My understanding is that I should take path names from the healthcare reference file rather than copy them from the examples folder. Have I got that right?**

You have. The plugin's `skills/rest-api/references/healthcare.md` file says that its endpoint methods and paths are generated from the `paths` object of the official Zoom API Hub, and that its purpose is endpoint discovery and inventory. It assigns a different job to the rest-api skill's `examples/` folder, which it refers to as `../examples/`: that folder is for orchestration patterns and is not the canonical source of path names. So confirm a path such as `/clinical_notes/notes/{noteId}` against the reference, and turn to the examples for patterns of orchestrating calls.